**Questions and Answers on the VideoDB Plugin's Skills**

*Which skills and commands does the VideoDB plugin for Claude include?*
There are six skills, named screen-recorder, transcribe-video, vertical-shorts-and-reels, video-clips, video-editor and video-search. Alongside them are seven commands: `/clip`, `/find`, `/setup`, `/shorts`, `/subtitles`, `/summarize` and `/transcript`.

*Is transcription limited to video?*
No. The transcribe-video skill converts audio files as well as video files to text. Voice notes, podcasts, lectures, interviews, meeting or call recordings, YouTube videos and the user's own files are all named as cases.

*How do video-clips and video-editor differ?*
The video-clips skill takes material out of a video. It cuts either a time range, such as "cut 1:10 to 1:40", or a highlight reel or supercut of moments that fit what the user names. The video-editor skill edits on a timeline and can put a video together from the clips, photos and audio that the user has.

*Can the plugin choose the moments itself?*
The vertical-shorts-and-reels skill does that. Given a long video, it finds the strongest hooks, funniest moments, highlights or best parts for the user and turns them into vertical Shorts, Reels or TikToks.

*Does the plugin work with live footage?*
The screen-recorder skill covers live video and screen recording, on the condition that affected people receive prior notice and give consent. Cameras and live streams (RTSP, RTMP, HLS) can be connected, and the skill monitors events and sends webhook alerts.